The conversation record is what a `thinking` block's `signature` holds on Claude models with preserved thinking: the `system` prompt, the set of `tools` and every message before the block. The Claude API recomputes it on replay and requires a match. Blocks minted by a model without preserved thinking have no such record, so the check has nothing to verify and a replay of them can never show a prefix break. Capture test conversations on the target model for that reason.